**Do I need an Anthropic API key to create Managed Agents sessions on Google Cloud (Anthropic managed)?**

No. On Google Cloud (Anthropic managed), the beta Create Session request for Claude Managed Agents is authenticated with a Google Cloud access token in place of an Anthropic API key. The header is still `Authorization: Bearer`, but its value is the output of a `gcloud` command:

```bash
-H "Authorization: Bearer $(gcloud auth application-default print-access-token)"
```

The shell runs `gcloud auth application-default print-access-token` and inserts the token that it prints, so keep the double quotes around the header. If you are adapting a request written for `https://api.anthropic.com/v1/sessions`, this line replaces `Authorization: Bearer $ANTHROPIC_API_KEY`, and the URL changes to the `claude.googleapis.com` host as well.